**Reference card: Google token claims available to an Anthropic federation rule**

In Workload Identity Federation (WIF) for the Claude API, a federation rule tests the claims of the identity token that a Google Cloud workload presents. A sample decoded payload:

```json
{
  "iss": "https://accounts.google.com",
  "aud": "https://api.anthropic.com",
  "sub": "104892...",
  "azp": "104892...",
  "email": "inference-worker@my-project.iam.gserviceaccount.com",
  "email_verified": true,
  "exp": 1775527120
}
```

| Claim | What it holds | Use in the rule |
|---|---|---|
| `iss` | Google's issuer URL | Registered as the federation issuer |
| `aud` | The audience requested for the token | Registered on the Anthropic side |
| `sub` | Opaque numeric unique ID of the Google service account | Match it, together with `email` |
| `email` | Human-readable service account address | Match it, together with `sub` |

The numeric IDs in the sample are shortened. A rule should pin both `sub` and `email` rather than only one of them.

**Extra claims on Google Kubernetes Engine (GKE).** When a GKE workload using Workload Identity asks for its token with `format=full`, the payload carries three more entries:

- `google.compute_engine.project_id`
- `google.compute_engine.zone`
- `google.compute_engine.instance_name`

These become useful in the rule's `condition` matcher, which holds an expression in Common Expression Language (CEL). Inside that expression a claim is reached through the `claims.` prefix:

```text
claims.google.compute_engine.project_id == "my-project"
```

Conditions written over these three claims are the way to confine Claude API access to one specific cluster or node pool.